Can thinking be switched off in a Claude API request? On Claude Opus 5.5, Claude Opus 5.6 and Claude Sonnet 5.6 it cannot: thinking is always on, and the attempt fails with a 400 even at effort `low`. On Claude Opus 5 it can, provided the effort level in `output_config` is no higher than `high`. Trying it at `xhigh` or `max` on that model produces a 400. The setting in question, in Python SDK form, is `thinking={"type": "disabled"}`.